**I'm writing our runbook. Same lone failed check on workspace save, two storage settings: is the response identical?**

The response differs. When you save an Enterprise Frontier Safeguards (beta) workspace and the only failed check starts with "Another organization's External Storage", note which setting the error appears under:

| Error is under | What to do |
| --- | --- |
| **Sealed Safety Data storage** | Pick a new bucket name, with its own key and roles, and set it up again through **Connect storage**. |
| **Safety Case and Transcript storage** | Contact your Anthropic account team. |

So the runbook has a self-service path for the first setting and an escalation for the second. Both rows assume that this check is the only one the Claude Console lists as failed.